**Troubleshooting: a Claude coding agent does too much at once**

*Symptom: the host slows down while the agent runs shell commands.*
Claude's latest models execute independent tool calls in parallel. That covers speculative searches and file reads, and it also covers bash commands, where the concurrency can bottleneck system performance. To reduce parallel execution, add this line to the prompt: "Execute operations sequentially with brief pauses between each step to ensure stability."

*Symptom: Claude Opus 4.6 collects far more context than you asked for.*
This model explores more before acting than previous models did, particularly at higher settings of `effort`, the Claude API parameter that guides how deeply Claude thinks. The early work often improves the final result, but it can mean extensive context gathering or several research threads that nobody requested. Look for wording in your prompt that pushed an older model to be thorough, and tune it.

*Symptom: Claude Opus 4.6 calls a tool when it isn't needed.*
Overtriggering usually traces back to instructions written for models that undertriggered. Those tools are likely to trigger appropriately now, so work through these fixes:

- Swap a blanket rule such as "Default to using [tool]" for a targeted one: "Use [tool] when it would enhance your understanding of the problem."
- Delete lines such as "If in doubt, use [tool]," which cause overtriggering.
- Should the model stay overly aggressive after those edits, lower `effort` as a fallback.